**Why Claude may verify where an instruction came from**

While browsing, a supported model such as `claude-opus-5-6` can be steered to check that an instruction really originated with you before carrying it out. The trigger is an automatic scan of whatever the browser returned, page text and screenshots included, that flagged a possible prompt injection. Anthropic added this layer on top of training the model to resist injections; it does not make isolation, allowlists, or human confirmation unnecessary. Developers whose use case fits poorly, for instance one with nobody in the loop, can turn it off through https://support.claude.com/en/. The scanning is done by the browser use tool's classifiers.